# Decision guide: classifying an extra term on GPL v3.0 software

Use these questions when a program under the GNU General Public License v3.0 arrives with an added term. The License text is reproduced for FFmpeg 7.0.2 in the THIRD_PARTY_NOTICES.md file of anthropics/skills.

**Does the term make an exception from a License condition?** Then section 7 calls it an "additional permission". If it covers the entire Program, read it as included in the License, so far as it is valid under applicable law. If it covers only a part, you may use that part separately under it, but the whole Program remains governed by the License without regard to the permission.

**Is it one of the six listed kinds?** Section 7 allows these for added material when that material's copyright holders authorize them: warranty or liability terms differing from sections 15 and 16; preserved legal notices or attributions; a ban on misrepresenting origin or a duty to mark modified versions; limits on publicity use of names; withheld trademark rights; and indemnification of licensors and authors by someone conveying the material with contractual assumptions of liability.

**Is it non-permissive and not on that list?** It is a "further restriction" within the meaning of section 10. If the Program's notice says it is governed by the License along with such a term, you may remove the term.

**Do you want to add material whose license document contains a further restriction?** You may, if that document permits relicensing or conveying under the GPL and the restriction does not survive the relicensing or conveying.

**Are you about to act outside what the License expressly provides?** Section 8 voids such an attempt to propagate or modify and automatically terminates your rights, including patent licenses under section 11's third paragraph. Ceasing all violation reinstates a holder's license provisionally, and permanently if that holder gives no notice by reasonable means prior to 60 days after the cessation.